A token profile is the picture of where a Claude API workload spends its tokens, and it comes from one of two places. The preferred source is the Usage and Cost Analytics API, which reports real numbers when the organization's access permits those reads. The fallback is an estimate made by reading the code that builds the requests. Whichever source supplies it, the profile matters because a cost lever pays off according to the shape of the workload, not because it appears on a list of available techniques.